A design system in Claude Design holds an organization's brand, typography, color palette, and component patterns. Once it is in place, every project the team creates reflects them automatically. Having an experienced designer set it up is the single most important step before a Claude Design rollout. Without one, Claude Design still produces functional designs, but they are generic and don't reflect the brand. The rollout therefore follows an order: design system setup first, broader access afterward.